# How to remove a workspace's data when you stop using Claude Tag

Claude Tag lets Claude work in your Slack workspace and keeps its own record of that work on Anthropic's side. That record needs a deliberate action to delete. Letting the plan lapse, switching Claude Tag off, or simply not using it deletes nothing, apart from whatever a retention period for sessions removes.

1. **Disconnect the workspace or uninstall the app.** Either action deletes the workspace's Claude Tag data, with one exception: on Slack Enterprise Grid, an uninstall doesn't always delete it.

2. **Allow for background completion.** Deletion begins right away and finishes in the background. Copies can remain in routine backups for a limited period afterward, until they age out.

3. **Clean up inside Slack.** Messages, canvases, files, bookmarks, and pins live in Slack under the workspace's retention settings. Anthropic doesn't remove them as part of a Claude-side deletion, and after an uninstall it can't. Delete the ones you don't want in Slack.

4. **Clear your runners, if sessions ran in a self-hosted environment.** The actions that delete Claude-side data don't touch files a session left on your runners. Those files can include the local transcript, a copy of Claude's memory, uploaded files, and repository clones, and you delete them yourself. If the runners stay in service, giving every session its own fresh container keeps later sessions from reading such files.

5. **Treat bundles and connectors as organization items.** The bundles, connectors, and credentials set up for Claude Tag are owned by your organization rather than by any one Slack workspace, so list them separately from the workspace's data.